**When a failing eval doesn't stop the merge**

A team may add a CI workflow that scores its Claude prompt on each pull request, see the check turn red, and find that the change can still be merged. The workflow file alone can't prevent that, because a failed check only warns unless the branch demands that it pass. The setting lives on the branch itself. The fix is to mark this quick per-pull-request eval, known as a smoke eval, as a required check by enabling a branch protection rule.